Adspirer Search Ads, a paid search agent on the Claude marketplace for Google Ads and Microsoft Advertising (Bing Ads), takes on several keyword tasks according to its listing. It handles keyword research and match types. It harvests high-intent search terms. It also, in the listing's words, "prunes the negative keywords draining budget."